**Delete File on Google Cloud (Anthropic managed)**

Delete File, the Claude API endpoint for removing a file, is reached on Google Cloud (Anthropic managed) at `claude.googleapis.com`. The URL path holds the project, the location `global` and the workspace, followed by `/invoke/v1/files/$FILE_ID`. The bearer token is the output of `gcloud auth application-default print-access-token`.

```bash
curl https://claude.googleapis.com/v1/projects/$ANTHROPIC_GOOGLE_CLOUD_PROJECT/locations/global/workspaces/$ANTHROPIC_GOOGLE_CLOUD_WORKSPACE_ID/invoke/v1/files/$FILE_ID \
    -X DELETE \
    -H 'anthropic-version: 2026-10-21' \
    -H "Authorization: Bearer $(gcloud auth application-default print-access-token)"
```